**Translating wiki emoji into a recorded outcome**

Thumbs-up, shrug, fire and hourglass: those emoji mark security checks in the wiki of a startup that sells beehive sensors. Its firmware developer wants a fixed vocabulary, because nobody agrees on what the shrug means.

The Security posture page in claude.ai supplies one. There, a person makes an attestation, which records how the organization stands on a security control. An attestation's value is one of exactly three:

- Completed
- Accepted risk
- Failed

The developer can go through the controls on the page, settle with the team which of the three values describes each one, and attest accordingly. The hourglass has no matching value, so the team has to decide what it really meant. Anthropic stores the chosen value as a field of the control's latest attestation, along with when it was made and the account of the person who attested.